`httpx2` sits underneath version 1.x of `anthropic`, the Claude API's Python SDK, and carries its HTTP traffic. It is a fork of `httpx`, the library that the 0.x releases relied on, and it is maintained. During an upgrade, modules containing `import httpx` or `from httpx` deserve a look, because they may hand `httpx` objects to an SDK that is now built on the fork.